A manufacturer's infrastructure manager wants all office staff to use Claude Desktop through the gateway that her team already runs. Nearly everyone needs the same settings, with one variation for the design department, and she would prefer to skip creating new accounts for four hundred people.

An MDM profile fits this deployment of Claude Desktop on third-party (3P), the standard app plus a managed configuration for third-party inference. This delivery model suits a fleet that one configuration, or a few group-scoped profiles, can cover. Her case needs two: a general profile and one for the design group's devices.

A profile that points at the organization's own cloud provider or gateway needs no sign-in to Anthropic. If per-user credentials or frequently changing settings later made per-group profiles unwieldy, a bootstrap server would be the better choice.